# Troubleshooting: scheduled and background work in Claude Code 2.1.329

These entries cover changes made in Claude Code 2.1.329, released November 19, 2026.

**A saved scheduled task stopped running after the upgrade.**
In new signed-in sessions, most scheduled tasks saved by earlier versions need scheduling again. Schedule the task anew, or use `--resume` on the session that the task belongs to, which still runs it.

**A task did not come back when the session was resumed.**
Check how the session was closed. The release changed 'Exit and stop tasks' so that it ends the session's scheduled tasks, and they do not run again on resume. The exception is an exit made while Claude is responding.

**It is unclear what is still scheduled.**
Open the task list:

```
/tasks
```

Version 2.1.329 added four kinds of entry there: the session's scheduled tasks, `/loop` wakeups, the goal and the conversation's forks. Pressing x stops one, after a confirmation question.

**The background count looks different.**
The `/tasks` header and the footer's background count were changed to one number. It covers shells, monitors, MCP calls, agents, workflows and scheduled tasks.

**A Stop hook no longer finds a Monitor's script.**
Stop and SubagentStop hooks see running background work in `background_tasks`. Since this release, the script of a Monitor is listed there as `monitor` and no longer as `shell`, so a hook that matches only `shell` misses it.